**`modelOverrides` and gateway aliases in Claude Code**

A `modelOverrides` entry maps an Anthropic model ID to the alias that an organization's LLM gateway uses, such as `prod-opus`. The mapping keeps Claude Code's model capability assumptions constant across version upgrades. Without it, an ID that the installed version doesn't recognize runs on default assumptions for adaptive reasoning, the effort parameter, and the context window. An administrator can reach the same result another way, by routing Anthropic model IDs at the gateway, which is the service that forwards Claude Code requests to the model provider.